**Q: New to eval-driven iteration on a Claude app. If a round makes things worse, how do I undo it? Also, one round adds a file that didn't exist before, so there's nothing to diff it with.**

In the `/claude-api hillclimb` workflow, where each round changes the app and reruns a fixed eval, you edit the actual files in your codebase and save that round's diff to `vN/change.patch`. Here `vN/` is the round's directory, such as `v3/`. Having the patch on disk is what lets you revert the change cleanly.

For a brand-new artifact with no prior version, diff it against `/dev/null`. That way a round that creates a file still gets its own `change.patch`, like any other round.